**We like the regular Claude API request format and want the charges to come through Google Cloud Marketplace. How do we get from zero to a working call?**

The offering you are describing is Claude Models on Google Cloud (Anthropic managed), where Anthropic operates the Claude API and bills through Google Cloud Marketplace. Getting to a first call takes two stages: set up your account, then send the request. Both are explained at https://platform.claude.com/docs/en/build-with-claude/claude-models-on-google-cloud/anthropic-managed.

The account setup instructions tell you which services to enable on your project, and this offering comes with a new Anthropic organization for that project. Once setup is finished, requests go to `claude.googleapis.com` in the Claude API format, with `model` in the request body and the `anthropic-version` header.